**Q: Claude launched a subagent in the Claude Code VS Code extension and there's no Run in background action under it. Doesn't that mean I'm stuck until it finishes?**

Not necessarily. By default in VS Code, most subagents don't show **Run in background**. To learn why for a particular one, look at the agent map and see which agent it branches from.

If it branches from the main agent, the subagent started in the background. Claude isn't waiting for it, so you can keep working as you are. The action appears only when Claude is waiting for a subagent.

If it branches from another subagent, it's a nested subagent, and the action isn't offered for those.